Hoping to buy more room, the developer of a container deployment assistant slips an extra sentence in beside each command output he returns. His theory is that fresh user text counts as a fresh start for the token allowance.

Task budgets on the Claude API (beta, header `task-budgets-2026-03-13`) do not work that way. The budget covers one agentic turn, and a user message containing `tool_result` blocks continues the current turn, since the client is resolving tool calls that belong to it. Added content changes nothing. For `claude-opus-5-6`, this message stays on the same countdown:

```json
{
  "role": "user",
  "content": [
    { "type": "tool_result", "tool_use_id": "toolu_01", "content": "<npm audit output>" },
    { "type": "text", "text": "Also check the Dockerfile." }
  ]
}
```

A fresh budget comes with a user message that carries no tool results, though today earlier turns' history still counts while it remains in the context.